**Isolating the browser use tool's environment**

Claude's browser use tool runs on the developer's side: an executor, the application code that carries out Claude's tool calls, drives a real browser. Both the browser and the executor should live in a dedicated container or virtual machine with minimal privileges. The browser profile should be fresh and hold no credentials, and the environment should have no access to sensitive filesystems or internal networks. Any other tool that runs alongside the browser needs the same isolation.